**Q: Our finance export from the Usage and Cost Analytics API filters on `chat_cowork_unified`. Could it be missing anything now?**

It could miss some Claude Science plugin use. From the change announced on December 18, 2026, Claude Enterprise organizations have some of that use counted under the `science` product instead of `chat`, `cowork`, or `chat_cowork_unified`. The change covers the Usage and Cost Analytics API and the usage and cost reports of the Claude Enterprise Analytics API.

If your product filter lists any of those three values, add `science` to it. That value also covers the Claude Science app, so the export will pick up the app's usage as well. Earlier usage doesn't move: it stays under the product where it was first counted.